A manual agentic loop is code you write yourself to call the Claude Messages API, run the tools Claude requests and send back the results. It is the recommended choice over the SDK tool runner (beta) in three cases: human-in-the-loop approval, custom logging and conditional execution. Error interception and result modification are not among them, since the runner lets you inspect or change a tool result before it returns to Claude.